**An old admin binary left on an operator's machine**

A copy of the old admin CLI kept after an upgrade can surprise whoever reaches for it next. Its `find-message` command worked on release 0.18.0 of self-hosted Claude Managed Agents and started failing with 0.20.0. Look through scripts and aliases for that command, and point them at the tool supplied in the new archive, `cma-server-admin`.